The classification walk-through of the ai-inventory skill, in Anthropic's ai-governance-legal plugin (claude-for-legal repository), produces four fields for an AI system: `role`, `role_basis`, `tier` and `tier_basis`. Both basis fields carry the tag `[verify against current AI Act text]`. The skill's stated reason is that the EU AI Act article mapping is complex and the Act is still phasing in, and it makes the lawyer the owner of verification. Step 1 asks "Who does what to this system?" and ends with the role and a one-sentence `role_basis`.